`storage` is the customer-owned storage control in the Claude API's beta Google-managed data controls for Claude on Google Cloud's Agent Platform. It describes the end customer's Cloud Storage bucket that is set for each region. With `type: "disabled"` it is off and has no buckets. With `type: "enabled"` it has a bucket for at least one region and includes two maps keyed by region code: `buckets`, which leaves out regions with no bucket, and `status`, which may have no entry for a region that your organization is not offered.